**Streamable HTTP and OAuth on tunneled MCP servers**

Streamable HTTP is the transport that an MCP server must use to be exposed through a Claude Enterprise MCP tunnel. Transport is one of three conditions. The server must also require OAuth, and it must fit within the limits for MCP servers. All three apply to each MCP server that the tunnel exposes, so they are worth confirming before the tunnel stack is deployed and the servers are added as connectors.